Sofia fixed a typo in a button label and wants the pull request opened without a heavy review. Next week she'll finish a large refactor that deserves the most thorough look available.

Claude Code's `/ship` command, which opens a pull request and reviews the change, takes an effort level for that review: `low`, `medium`, `high`, `xhigh`, or `max`. Without one, the review runs at `high`. Sofia can type `/ship low` for the typo and `/ship max` for the refactor.

Order matters when she adds another argument. The effort level goes first:

```
/ship low +my-lint-bot
```

This asks for a low-effort review and also has Claude read comments from `my-lint-bot`. The effort argument belongs to `/ship` alone. `/steward`, which skips the review on an open pull request, doesn't take it.